While wiring up a chess-coaching app on Claude Mythos 5.1, a developer is unsure where an empty system entry that only adjusts how hard Claude works may sit.

That entry is per-message effort on the Claude API (beta `mid-conversation-output-config-2026-07-01`, platform-dependent): `role: "system"`, `content: []`, `output_config: {effort: ...}`. On its own it is accepted anywhere in `messages`. It should still be added after everything already sent and kept in place.

System messages with content follow placement rules. They must follow a `user` message (or an `assistant` message ending in server-tool use), be last or followed by an `assistant` turn, and never be `messages[0]`. When the effort message sits next to one of these, both messages must obey those rules. If the app sends "Hint mode on" beside an effort change, it can place the pair after the player's message, at the end.